Polling an environment's work queue and sending results back to sessions both require authorization. For a self-hosted worker in Claude Managed Agents (beta), outside the cloud platforms where platform credentials take over, that authorization comes from one credential. Keep it in a secrets manager, leave it out of sandbox images and environment files, and replace it right away on any suspicion of a leak. The credential is the environment service key, `ANTHROPIC_ENVIRONMENT_KEY`.